**Questions and Answers on the Zoom Windows Meeting SDK Architecture Guide**

*Where is the guide, and what does it argue?*
"SDK Architecture Pattern: The Universal Implementation Formula" is a concept guide in the Zoom plugin, kept at `partner-built/zoom-plugin` in Anthropic's knowledge-work-plugins GitHub repository. It holds that a single consistent pattern runs through every feature of the Zoom Windows Meeting SDK, so that someone who understands the pattern needs only the `.h` header files to implement any feature.

*How does a listener start receiving a feature's events?*
A listener is a class that implements a feature's event interface. It is passed to the feature's controller with `controller->SetEvent(listener)`, after which the controller's methods are called. With `audioCtrl` as the audio controller and `MyAudioListener` as the listener class, the guide shows:

```cpp
audioCtrl->SetEvent(new MyAudioListener());
audioCtrl->MuteAudio(userId, true);
```

*Which interfaces serve breakout rooms, webinars and audience tools?*
Breakout rooms use `IMeetingBOController`, fetched with `GetMeetingBOController()`, and webinars use `IMeetingWebinarController` from `GetMeetingWebinarController()`. `GetMeetingQAController()` yields `IMeetingQAController` for Q&A, and `GetMeetingPollingController()` yields `IMeetingPollingController` for polls and surveys. The whiteboard relies on `IMeetingWhiteboardController` from `GetMeetingWhiteboardController()`, and live streaming on `IMeetingLiveStreamController` from `GetMeetingLiveStreamController()`.

*Does every controller interface begin with `IMeeting`?*
No. For captions, `GetMeetingClosedCaptionController()` returns an `IClosedCaptionController*`. For emoji reactions, `GetMeetingEmojiReactionController()` returns an `IEmojiReactionController*`. Both getters include "Meeting", and both interface names leave it out.